Before installing anything new, Priyanka, a backend developer who volunteers as treasurer for her running club, likes to see exactly what actions an add-on can take. A clubmate has suggested a tool for making charitable gifts from inside an AI chat, and she asks what it actually exposes.

The Fundraise Up for Donors plugin, which connects an assistant to nonprofits on the Fundraise Up platform, provides seven tools:

```
get_organizations
get_campaigns
search_campaigns_by_intent
create_donation_session
update_donation_session
confirm_donation_session
get_donation_session_status
```

Three of the names refer to organizations and campaigns, and the other four refer to a donation session. That split lines up with what the plugin does: it finds a nonprofit, lists its active campaigns, and initiates a donation through the nonprofit's own Fundraise Up checkout.